Every Monday, an events coordinator at a trade association sends her director a note with two halves: the Zoom sessions already held and the ones still ahead. She would like a small script to gather both.

The Zoom Meetings API has one report for each direction, and the Meetings reference of the Zoom plugin for Claude lists both under Reports. Looking back, `GET /report/history_meetings` gets the history meeting and webinar list, and its operation ID is `Gethistorymeetingandwebinarlist`. Looking ahead, `GET /report/upcoming_events` gets the upcoming events report, with the operation ID `reportUpcomingEvents`.

```
GET https://api.zoom.us/v2/report/history_meetings
GET https://api.zoom.us/v2/report/upcoming_events
```

The history list covers webinars as well as meetings, despite the path name. The reference says to confirm each operation's exact scopes on its Zoom API Hub page before building.